Tuan Aziz wants to see how a tool on his MCP server holds up under heavy use. He already has a connection open, and he was about to write a shell loop that calls the tool again and again.

`mcpdo`, the experimental command-line client in the `@modelcontextprotocol/inspector` package, has load testing built in. Adding the `--load` flag to `tools/call` load-tests the tool over the connection he already holds, so he connects as usual and then uses `tools/call --load` in place of his loop.

To see the exact options that go with it, Tuan checks the built-in help, which is the authoritative list of commands and flags:

```bash
mcpdo connect my-server
mcpdo tools/call --help
```